To find out whether a cloud recording call worked in the Zoom Video SDK for Windows, store its result and test it for equality with `ZoomVideoSDKErrors_Success`. The Windows example in the partner-built Zoom plugin, in Anthropic's `knowledge-work-plugins` repository, applies the pattern to the recording helper pointer `m_recordingHelper`:

```cpp
ZoomVideoSDKErrors err = m_recordingHelper->canStartRecording();
if (err == ZoomVideoSDKErrors_Success) {
    return true;
}
```

The same test works for `startCloudRecording()`, `stopCloudRecording()`, `pauseCloudRecording()` and `resumeCloudRecording()`, because these `IZoomVideoSDKRecordingHelper` methods all return `ZoomVideoSDKErrors`.